Noor maintains an assistant that reads photos of warehouse shelves and calls stock-lookup tools. Searching her recorded traces for `tool_use` finds nothing, and the photos aren't there either.

When the Anthropic Python SDK's OpenTelemetry tracing (beta) runs with `content_mode` set to `content`, it converts each Messages API block into a typed part on the span, the record of one request:

- `text` becomes `{"type": "text", "content": "..."}`
- `thinking` becomes `{"type": "reasoning", "content": "..."}`, and the block's `signature` field is dropped
- `tool_use`, `server_tool_use` and `mcp_tool_use` become `{"type": "tool_call", "id", "name", "arguments"}`
- `tool_result` and server tool results become `{"type": "tool_call_response", "id", "response": [...]}`
- `image`, `document` and anything else keep only their type, such as `{"type": "anthropic_image"}`

Noor should search for `tool_call` and `tool_call_response`. The span shows that a photo was sent but never contains its data.